The Research Desk workshop in anthropics/cwc-workshops arranges its agents in layers. The user chats with a head of research agent, which dispatches one filing analyst per ticker through a custom tool that the app's own server fulfils. Each analyst delegates to sub-agent specialists, is graded by an outcome rubric, and writes what it learned into a shared memory store. The app is built with Next.js and TypeScript. The only Python in the system is `edgartools`, the SEC filings package, which runs inside the agents' sandbox.